An IT administrator at a logistics firm is preparing twenty laptops for a training day on building agents. His draft checklist includes trial accounts for a ticketing system, a calendar service and a monitoring tool, because he assumes practice agents need real systems to query.

For the Agent SDK Workshop (anthropics/agent-sdk-workshop), which teaches the Claude Agent SDK for Python, he can delete those lines. The workshop has two requirements. The first is Python 3.10 or later, because the SDK uses modern type syntax. The second is an Anthropic API key. Every tool in the workshop is backed by local mock data, meaning stand-in data kept on the machine, so no external services or extra credentials are involved. On each laptop he can run `./workshop check` (on Windows, `python workshop check`) to confirm the Python version, the API key and the SDK.